Priya maintains a monorepo whose project skills are generated by a script, each with many automatic checks and long tool-name patterns. Late in a long Claude Code session, one skill runs with none of its checks.

She may have hit the skill hook limit. Hooks are handlers that run automatically during a session, and a matcher is the pattern that decides when they fire. In Claude Code v2.1.304 or later, every source of skills has its own limit per session. The project is one source, the personal skills folder is another, and each plugin counts separately. Skills from a single source can register at most 1,024 hooks, and the matchers of those hooks can total at most 16,384 characters.

A matcher counts once for each hook under it, so `Write|Edit` (10 characters) with three hooks uses 30. A skill past the limit runs without any of its frontmatter hooks.